A founder of a small software company looks at the monthly bill for the language model behind her product and wonders whether changing models could bring it down without hurting what customers receive. She wants an example from a company of similar size.

Anthropic's case study of Pulpit AI, a small company whose tool turns sermons into content, offers one. It reports an 80% reduction in operational costs while high-quality output was maintained. Michael Whittle, Founder and CEO, tied the saving to one change: "When we integrated Claude Sonnet into our platform, our costs went down 80% overnight."

The figure is Pulpit AI's own result from switching to Claude Sonnet, having previously used a different LLM (large language model). The founder should read it as that company's reported experience.